**I heard Man Group's Claude Code setup was just a small pilot with a dozen or so quants. Is that right?**

No, the reported scale was much larger. The description of Tushara Fernando's Code with Claude London session, "Building signals that trade themselves," says that Man Group's governed skills framework and core data layer had been scaled across "~750 developers and quants and 100+ skills." The figure of about 750 covers developers and quants together, and the skill count is more than 100. These are the same two components that, according to the description, taught Claude Code how the firm's quants have worked for decades. The work had also gone beyond a trial, since the description says AI-proposed trading signals were in production with real capital.